**Q: When compaction summarizes my agent's conversation on the Claude API, is it just luck which details make it through, or do I get a say?**

You get a say. Compaction, the beta context edit `compact_20260112`, replaces the prior turns with a summary, and that does lose information. The loss is controlled, however: the summarizer prompt determines what survives. You can rely on the default prompt or supply a custom one through compaction's `instructions` string. What belongs in that prompt depends on the workload. A coding agent and a research agent might both use compaction, but the instructions that work for one won't work for the other. Specific figures are a typical casualty of summarization, so check for them when you test.